**`ant --api-key` fails with `flag provided but not defined`. Typo or removed?**

Removed. Version 2.0.0 of `ant`, Anthropic's CLI for the Claude API, drops both `--api-key` and `--auth-token`, since a secret typed as a flag value shows up in shell history and process listings. Both flags had printed a deprecation warning from v1.27.0 on.

For an API key, use `ANTHROPIC_API_KEY`, `--api-key-stdin`, or `ant auth login`. For an authentication token, the options are `ANTHROPIC_AUTH_TOKEN` and `--auth-token-stdin`.

```bash
# Before
ant --api-key "$KEY" models list

# After
export ANTHROPIC_API_KEY="$KEY"
ant models list
```